**Why Claude Code rejects a UNC or `/net` path when the checkout is local**

When a session's checkout is on a local disk, Claude Code has no way to confirm that a path like `\\server\share\file`, a `/net` automount path, or a drive located off your machine avoids the main (shared) checkout. A write to such a path, or a command whose working directory is spelled that way, is therefore stopped. Isolating the session in a worktree won't help, because the refusal holds either way. The component responsible is Claude Code's worktree-isolation guard.